Each custom tool call has 325 seconds to finish when a Claude Managed Agents client lets the SDK run its calls. Custom tools are the ones that your application executes, and the helper enforcing that allowance is the session tool runner, which ships in the Python, TypeScript and Go SDKs. A Go developer whose tool needs a different amount of time can adjust the 325-second value, and the option for doing so is `ToolTimeout`.